**Q: How do I tell a real problem from a hiccup when `scan_unavailable` shows up in the Claude Enterprise Plugins API?**

Look at how widespread it is and how long it lasts. If every scanned plugin in a response reads `scan_unavailable`, scan results might simply be unavailable at that moment. Your security inventory should skip its `content_scan` tests for those plugins in that run, and should not treat the result as a change when deciding which versions need downloading and reviewing again.

Flag a plugin in two other cases: when it reads `scan_unavailable` while other plugins do not, or when it reads that way in several runs in a row.